**Q: If I let Claude "map" our records, doesn't that copy our donor details into its memory?**

It doesn't. The `/where-things-live` skill, part of the Claude for Nonprofits plugin in Claude Cowork, saves only the name of the tool or place where each record is kept, without any details from the records themselves. Claude asks where you keep each kind of record: donor and gift records might be in a donor database, grant files on a shared drive, and budgets somewhere else. It then shows the whole map in the chat and confirms that it is saved to memory. Review the entire map when it appears and correct any location that is wrong.